Both `environment_not_found` and `environment_archived` concern the value of `settings.environment_id` in a Claude Tag API request (beta, Claude Enterprise organizations only).

- `environment_not_found` has status `404`. The setting names no environment or runner pool that your organization can use for this channel or workspace. Fix the setting, not the ID in the request path.
- `environment_archived` has status `400`. The setting points at an environment that has been archived, so name an active one instead.